Choosing which Sentry organization and project to triage is left to the user in the Sentry triage quickstart for Claude Managed Agents, and its CLAUDE.md forbids Claude from guessing. Claude presents the organizations and projects available to that user and waits for a pick. The list comes from the installed Sentry plugin. If its `sentry` MCP server is still unauthenticated, the fix is for the user to sign in after running `/mcp`, which Claude is instructed to request.